**Using a gcloud access token to read a vault credential**

An access token from gcloud can serve as the bearer token on a curl request for a vault credential. Shell substitution runs the gcloud command and inserts its output into `Authorization`, while two more headers set the version and the beta:

```bash
-H 'anthropic-version: 2026-10-21' \
-H 'anthropic-beta: managed-agents-2026-04-01' \
-H "Authorization: Bearer $(gcloud auth application-default print-access-token)"
```

These are the headers of the example call to the Claude API's beta Retrieve a Credential endpoint on Google Cloud (Anthropic managed).